Weeks after launch, a scheduling clerk finds that an earlier day's numbers need correcting and asks whether today's run will go back and rewrite old days. In the Claude for Manufacturing plugin it will not. Back-fill, the storing of records for several past production days at once, happens a single time, on the run that creates the dashboard. Later runs write their own production day. To fix the earlier date, the clerk re-runs that day, which overwrites its record by key.

The plugin's rules also cover a dashboard with no history at all. The trend panel says so in a sentence, *"First run: no stored history yet. The trend starts tomorrow."*, and the week-over-week comparison is skipped, not shown empty.